A finance controller is forecasting next quarter's software costs. Employees talk to Claude in Slack all day, some in team channels and some in private chats, and she needs to know who is charged for which.

Claude Tag, the Slack integration in beta on Team and Enterprise plans, splits billing by where the request is made. Tagging @Claude in a channel is billed to the organization. A direct message with Claude is billed to the person's own Claude account instead.

So when an engineer tags @Claude in the release channel, the organization pays, and when the same engineer opens a direct message, the usage lands on that engineer's account. For the channel side of her forecast, she can ask a Primary Owner or Owner for the per-channel spend breakdown in the admin console's usage settings. Claude Tag is consumption-based, so that spend follows usage rather than headcount.